**Where is the call that produces an action URL for a user profile?**

*A teammate told me to "generate an action URL" for one of our user profiles with the Anthropic Python SDK. I looked at the methods directly on `client.user_profiles` and found nothing with that name. Am I looking in the wrong spot?*

You need to go one level deeper. Action URLs are a sub-resource of user profiles, reached through `client.user_profiles.action_urls`. Its `create` method takes the profile's ID first, followed by keyword parameters:

```python
action_url = client.user_profiles.action_urls.create(user_profile_id, **params)
```

Behind that line is a POST to /v1/user_profiles/{user_profile_id}/action_urls. The result is typed as `UserProfileActionURL`.